Anthropic's Claude Team plan lets a team create a workspace in which members get increased usage of Claude, along with tools for managing users and billing. When the plan launched on May 1, 2024, Anthropic described it as "the best way for teams across industries to leverage our next-generation Claude 3 model family." That assessment was Anthropic's own, made at launch and tied to the Claude 3 models.